**Five companies to research. Will Claude go through them one at a time?**

Not in Claude Cowork. When a task has independent parts, Cowork runs them at the same time instead of one after another. Researching five companies is that kind of task, and so is checking every contract in a folder. The condition is that the parts are independent, meaning that one doesn't need to wait for another. Delegating parallel work is available only in Cowork, the mode where you describe a goal and come back to a finished result. Claude Chat, the turn-by-turn conversation, does not offer it.